**How can PHP send a gateway token and a Claude API key on the same request?**

*Our gateway checks a bearer token, then forwards to Anthropic, which needs the real key. The upgraded client refuses both arguments.*

With the PHP SDK release for Claude API version `2026-10-21`, give `Anthropic\Client` only the gateway token, as `authToken`. Then add the `X-Api-Key` header carrying your API key in a middleware, and leave `apiKey` out of the constructor, since passing it alongside `authToken` throws `\InvalidArgumentException`.

The gateway has a job as well: it should strip its `Authorization` header before forwarding. The Claude API expects each request to carry a single credential, so the gateway token should stop at the gateway and only the key should continue on.